**Adding seats to a Claude Enterprise plan: timing and charge**

Adding seats to a Claude Enterprise plan is possible at any time during the annual term, so an organization does not have to wait for renewal to grow its seat count. New seats are prorated for the remainder of the billing cycle. The charge for them is made immediately.